# Letter to the administrator of our authorization server

Hello,

Our self-hosted Claude Managed Agents deployment uses workload authorization grants, a beta feature. Our servers sign a short-lived JWT for an agent and trade it with you for an OAuth access token. You will hear from us in four situations.

**A new agent.** We first declare the MCP server on the agent itself (never the session), with its toolset, exact URL and no `auth` field. We then send you the agent's ID and the IDs of subagents that call that MCP server. Please allow them for that MCP server and scope. This recurs for every agent.

**Refusal tests.** Two of our test sessions should be turned away. One uses an agent that you don't know, with the same entry and vault. The other uses the allowed agent with a test vault whose credential adds only an existing scope that the agent can't have. Our logs must show a `cause` of `grant_refused` for both session IDs, with an `answer` of `invalid_grant` for the first and `invalid_scope` for the second. If the second line doesn't appear, that test passes only when you confirm that you issued the token without that scope.

**Stopping an agent.** We remove the MCP server's entries and toolsets from the agent and from every subagent that any of its versions lists. New calls then fail, though a running call can finish. Please refuse all of those IDs and revoke their tokens.

**A leaked signing key.** We apply each leak rule from our issuer setup right away, and authorization servers count among the receivers in those rules, so expect a request. We will also ask you to revoke our agents' tokens, knowing that revoked tokens can work until expiry.

Thank you,
The platform team